Volunteers at a rowing club get their committee action items through a Windows meeting bot, and the items arrive in Zoom chat as one dense block. Henrik, who maintains the bot, wants ordered steps shown with numbers, loose items shown with dots, and the chair's remark set off as a quotation.

The Zoom Windows Meeting SDK has a method for each on `IChatMsgInfoBuilder`, the object used to build a chat message before it is sent. According to the chat example in the partner-built Zoom plugin, found in Anthropic's knowledge-work-plugins repository, `SetBulletedList(start, end)` applies bulleted list style, `SetNumberedList(start, end)` applies numbered list style, and `SetQuotePosition(start, end)` applies quote style.

None of the three needs an attributes argument. Henrik sets the text with `SetContent`, works out the 0-indexed character range of each part, applies the matching method to that range, and calls `Build()`.